# Troubleshooting uploaded plugins in Claude Tag

These entries cover plugins that an admin uploads as an archive through organization settings for Claude Tag. A plugin is a package of one or more skills, the instructions that teach Claude a tool or process. Its manifest is the file `.claude-plugin/plugin.json`.

## The archive is rejected at upload

**Count the manifests.** An archive with more than one `.claude-plugin/plugin.json` is rejected. This archive holds two plugins, each with its own manifest, and fails:

```text
datadog/.claude-plugin/plugin.json
incidents/.claude-plugin/plugin.json
```

Give each plugin its own archive.

**Check how deep the manifest sits.** It must be at the archive root or inside a single top-level folder. The path `datadog/.claude-plugin/plugin.json` qualifies. The path `exports/datadog/.claude-plugin/plugin.json` does not, so rebuild the archive without the extra folder.

**Confirm the file type and size.** The upload takes a `.zip` or `.plugin` archive no larger than 200 MB, and its contents have to be a Claude Code plugin. The 512 MiB limit is a separate figure that applies to the repository archive downloaded during a GitHub sync.

## The upload succeeded, but Claude doesn't use the skill in a channel

A newly uploaded plugin sits in the organization's catalog without being attached anywhere. Until an admin attaches it, no channel has it.

To fix this for the places a particular bundle covers, go to `claude.ai/admin-settings/claude-tag`, open the bundle on the **Bundles** tab under **Claude's access**, and select **Add**, then **Plugin**. If all of Slack should have the plugin, use the **Skills and plugins** tab under **Claude's access** instead.